Grouping AI agents or adopting a naming convention became necessary at TRY because staff had built so many that people needed help finding the right ones. That observation came from TRY's CCO, Kaare Øystein Trædal, in an Anthropic case study. The specialized agents served creative, strategic and operational functions at the Norwegian advertising group, and employees made them with Claude Enterprise.